Mei is an engineering manager whose team is starting a new app while winding down an old one. She needs a fresh place for the new app's test mail, wants a cluttered test mailbox cleared, and wants the old app's setup removed.

The Mailtrap plugin for Claude is an MCP (Model Context Protocol) server with tools for Mailtrap's sandbox, its email testing environment. Three of them handle sandbox projects:

```
list-sandbox-projects
create-sandbox-project
delete-sandbox-project
```

Five handle sandbox inboxes:

```
create-sandbox-inbox
get-sandbox-inbox
update-sandbox-inbox
delete-sandbox-inbox
clean-sandbox-inbox
```

For the new app, Mei needs `create-sandbox-project` and `create-sandbox-inbox`. The cluttered mailbox calls for `clean-sandbox-inbox`, which is a separate tool from `delete-sandbox-inbox`. To remove the old setup, `list-sandbox-projects` shows the projects and `delete-sandbox-project` deletes one.